**Q: My understanding is that E2EE isn't available when a Zoom meeting runs in the browser via the Meeting SDK. Correct?**

Correct. The Zoom Meeting SDK for Web does not support end-to-end encryption (E2EE) on any browser or platform, according to the feature matrix in the Zoom plugin's browser support reference, part of the anthropics/knowledge-work-plugins repository. What it does support everywhere is encryption with TLS 1.2 + AES-GCM, which is marked as available on Chrome, Firefox, Safari, Edge, iOS/iPadOS and Android.

One other feature is unsupported across all six platforms: being remote controlled. A participant using the web SDK cannot be remote controlled, whichever browser or device they join from.